Approval for an IP allowlist change can take days in many organizations, so it is worth starting well ahead of a rollout of Claude in Slack. If some of the company's services accept traffic only from approved IP addresses, the person planning the setup should contact the network team at the outset. What they send is the network requirements request for Claude Tag, the Team and Enterprise product that puts Claude in Slack channels.